Single sign-on is how people enter the console, the browser interface of a self-hosted Claude Managed Agents server. Clicking **Continue with SSO** signs you in through your identity provider. The server API key does not work as a login here. Should the console report that logging in isn't set up on this server, the sign-in setup is still outstanding, and an administrator has to complete it. That setup is done once.